**When signing in to a service from Claude doesn't work**

Closing other Claude tabs, opening a private window, and then disconnecting and reconnecting is the first remedy when a sign-in to an outside service is unsuccessful. The next one happens on the service's side: revoke the access granted to Claude in its settings and repeat the connection. Access might also have to be switched on by whoever administers the service. These are the troubleshooting steps for an authentication failure with a Claude connector.